**`agent abandoned after 6 attempts`**

`agent abandoned after 6 attempts` is an error from a Claude Code dynamic workflow, a script that orchestrates subagents through `agent()` calls. It means the agent's attempts ended in different ways, and the error lists those ways in order. An agent restarts at most five times, and any restart you request with `r` counts toward that total. When the sixth attempt also stalls, the `agent()` call fails.